A reply from Claude can end because no room is left in the context window, which must hold the input and the generated output together. The Claude API marks such a response with `stop_reason: "model_context_window_exceeded"`, so checking that field tells you the output stopped at the window's limit. No setup is needed to see this value on Claude 4.5 models and newer, where it is standard. For an earlier model, you have to opt in by adding the beta header `model-context-window-exceeded-2025-08-26` to the request.